**Q: My Admin API key has `read:plugins`. I passed a sibling org's ID as `organization_id` to list its Claude plugin marketplaces and got a 404. Why?**

That key can't read another organization. On `GET /v1/organizations/plugin_marketplaces`, pointing `organization_id` at a different organization is reserved for a `read:org_audit` or `read:compliance_org_data` key created for all of a parent organization's linked organizations, and even then the target must be a child of that parent. Every other key, including yours, may supply only the ID of its own organization. Any other organization produces the 404 you saw.

A separate rule covers keys that have no organization of their own. For those, `organization_id` is mandatory on every request, even though the parameter is otherwise optional.